**Passing hook variables to the PowerShell tool**

A variable that a hook saves can reach the commands Claude executes in Claude Code's PowerShell tool, which is in preview. This works on Claude Code v2.1.296 or later, and only under certain conditions, so the version is the first thing to check when a value is missing. The channel that carries the variables from hooks to PowerShell commands is `CLAUDE_ENV_FILE`.